Visibility that spans Claude Platform as well as Claude Enterprise, down to the users, agents, MCP servers, connectors, and tools involved, is offered by one of the Claude Compliance API integrations. Claude activity is set against identities and configurations elsewhere in the environment so that risky behavior can be detected and exposure remediated. The provider is Valence Security. What the API delivers differs by product: Claude Enterprise includes conversation content, while Claude Platform is limited to activity feed events.